**The Meeting.ai Plugin in the Claude Marketplace**

Meeting.ai is one of the plugins listed in the Claude marketplace. Its listing sums up the purpose in one line: "Record, read, and share your meeting notes with Claude." The listing shows four included skills, each a named component with a description of the situations in which it should be used. They are `meeting-ai-edit-notes`, `meeting-ai-overview`, `meeting-ai-record-meeting` and `meeting-ai-setup`.

Two of the four deal with getting connected and getting oriented. The `meeting-ai-setup` skill covers the connection itself. According to the listing, it applies in four situations: the user wants to connect Meeting.ai, the user is asked to sign in or authorize, the user sees an authentication error from a meeting-ai tool, or the user asks how to switch the workspace that the Meeting.ai connector uses.

The `meeting-ai-overview` skill answers a different kind of need. It is meant for a user who asks what Meeting.ai can do, and also for a user who asks about their own material in Meeting.ai. The listing names these topics: meetings, notes, transcripts, action items, contacts, Drive files, exports, tags, sharing and workspaces.

Workspaces appear in both descriptions, in different roles. A question about the user's workspaces in Meeting.ai matches the description of `meeting-ai-overview`, while the specific question of how to change which workspace the connector uses matches the description of `meeting-ai-setup`.